**Q: I noticed `service_account_name` under the target of my `anthropic_federation_rule`. I'm guessing that's only informational and I can't pick the account by name?**

Correct. In the Anthropic Terraform provider, `target.service_account.service_account_name` is a read-only String. It reports the service account's display name at read time, and it is ignored on writes, so it plays no part in choosing the account.

The attribute that identifies which service account the federation rule mints tokens for is its sibling, `service_account_id`, which takes the account's tagged ID, such as `svac_01SDCCSbTxrXDpWc1phhtcfK`.